Claude Platform on AWS supports customer-managed encryption keys (CMEK), which are keys that a customer holds and Anthropic uses to encrypt certain data at rest. The key comes from AWS KMS, but the setup instructions are specific to Claude Platform on AWS and are separate from the general AWS KMS instructions for Claude Platform and Claude Enterprise. They are meant for organizations whose Claude Console sidebar shows **Account managed by AWS**.